**Q: I assume that if we trust another org for Managed Agents sandboxes, calls with its keys still follow our settings and count against the agent's budget. Correct?**

Neither part holds. In Claude Managed Agents (beta), trusting an organization lets its API keys and access tokens work in your sandboxes. Calls made with those credentials are governed by the trusted organization's settings for data retention, encryption and region. They also sit outside the agent's controls: its budget, approvals and tool settings don't apply.

There is a security cost too. If malicious code runs in one of your sandboxes, it can send your data to any organization on the trusted list. Add an organization only when you would trust it with the entire contents of your sandboxes.